Omar builds internal tools at an architecture firm. A second team has started its own workspace in the firm's Claude API organization, and he needs an existing service account to cover it too. Afterwards he wants to confirm which workspaces that account has.

One Claude API path handles both steps, with `{service_account_id}` replaced by the account's ID. Adding a workspace to the service account uses `POST`:

```
POST /v1/organizations/service_accounts/{service_account_id}/workspaces
```

Listing the service account's workspaces uses `GET`:

```
GET /v1/organizations/service_accounts/{service_account_id}/workspaces
```

For both requests, Omar needs an OAuth access token with the `org:admin` scope, obtained through `ant auth login --scope org:admin` or a workload identity federation rule. The Claude API does not accept Admin API keys on these endpoints.